"What happens if I configure nothing?" asks a developer reviewing a veterinary clinic's scheduling agent. It has built-in tools, a reminder function in the clinic's own code, and a calendar reached through an MCP server, and none of them has an approval setting.

Claude Managed Agents (beta) fills the gap with a default permission policy that depends on the kind of tool. In the API:

- The agent toolset defaults to `always_allow`, so calls run without a check.
- Custom tools, such as the reminder function, also default to `always_allow`.
- MCP toolsets default to `always_ask`, so each calendar call waits for approval.

Amazon Bedrock differs. An agent toolset or MCP toolset that a request sends with no permission policy gets `auto`, where the server determines whether to allow, deny or ask. Where `auto` isn't available, it gets `always_ask`.